**I pointed `ANTHROPIC_DEFAULT_SONNET_MODEL` at Claude Sonnet 5.5, so my auto mode safety checks now run on 5.5 too, right?**

No. In Claude Code, that variable can decide which model acts as the auto mode classifier, the model that reviews actions in place of permission prompts. There is an exception for newer models: when the variable names Claude Sonnet 5.5 or later, or Opus 5.5 or later, the classifier runs on Claude Sonnet 5 instead.

The variable only comes into play when two earlier cases don't apply. An Anthropic-configured classifier model takes priority, and after that a session running on Claude Sonnet 4.6 uses Sonnet 4.6 as its classifier.